**Slash commands and plain requests compared: two ways to use the Vercel plugin**

The Vercel plugin, which the Claude plugin marketplace on claude.com lists with the tagline "Build and deploy web apps and agents," exists so that developers can deploy and manage their Vercel applications from inside Claude Code. It accepts instructions in two forms. A slash command is a fixed name that begins with `/`. A natural-language request is an ordinary sentence that states what the developer wants done.

| Goal | Slash command | Natural-language request |
|---|---|---|
| Push the application to production | `/deploy` | "deploy my app to Vercel" |
| Fetch and analyze deployment logs | `/vercel-logs` | "check my deployment logs" |

The command column is the explicit route. Typing `/deploy` sends the application to production, and typing `/vercel-logs` retrieves the deployment logs and analyzes them. Using this route depends on knowing the command's exact name.

The request column is the conversational route. The marketplace listing says that a developer can also say "deploy my app to Vercel" or "check my deployment logs" to trigger these capabilities. The sentence describes the task, and no command name appears in it.

What differs between the columns is how the instruction is phrased. Both forms are entered in Claude Code, and both trigger the plugin's deployment and log capabilities on Vercel.